**How to take a Console-built agent into Python**

These steps apply to Claude Managed Agents (beta, header `managed-agents-2026-04-01`) and use the Python SDK.

**1. Confirm the behavior first.** Open the inline session runner in the Claude Console, which starts a test session on the same page as the agent's configuration. Send a few messages and watch the event stream. No other route checks as quickly whether the system prompt and the chosen tools lead to the behavior you want.

**2. Take the generated request if you need it.** During configuration, Console displays the API request that corresponds to your settings. When you are happy with the agent, you can copy that request into your code.

**3. Collect two identifiers.** Copy both the agent ID and the environment ID out of Console. Your code refers to these when it creates sessions.

**4. Create a session.** With `client` as your SDK client, pass the IDs to `client.beta.sessions.create`:

```python
session = client.beta.sessions.create(
    agent="agent_01J8XkN5uT3vHpLqRfWdY2",
    environment_id="env_01K2mPsT7hNwR4jXuLvCqD8",
    title="My first session",
)
```

The agent ID goes in `agent`, and the environment ID goes in `environment_id`. The `title` argument here labels the session "My first session". Substitute the values from your own Console for the two sample IDs.